How a Claude Code cloud session begins determines whether it can use a server's skills. Sessions opened at claude.ai/code, in the Desktop app, or in the mobile app qualify. Sessions launched with `claude --cloud` or from Slack do not, and neither do scheduled tasks, claude.ai project threads, or self-hosted environments. Outside the cloud, a terminal (JetBrains IDEs included), the VS Code extension, and local Desktop app sessions all support the feature, which is called MCP skills.